**Our setup uses fixed role names. If I re-select a Draining bucket and the save goes green, writes are working, right?**

Not necessarily. With fixed role names, and also on Claude Platform on AWS, Anthropic doesn't check a **Draining** bucket before the workspace save. (A bucket is **Draining** when no workspace uses it now but one did.) The save can therefore succeed even though Anthropic can't write to the bucket.

For customer-owned Amazon S3 storage in Enterprise Frontier Safeguards (EFS, in beta), once the bucket's IAM roles have been removed, don't select it for a workspace until they're back. If CloudFormation created the roles, redeploying the template won't restore access, so contact your Anthropic account team first.